# Decision Guide: Ways to Use Claude in Microsoft 365 Apps

Anthropic's announcement of Claude for Microsoft 365, its add-ins for Excel, PowerPoint, Word and Outlook, named several ways to work with Claude in those applications. The right one depends on what a person or organization already has.

**Are you on a paid plan, using Mac or Windows?** All Mac and Windows users on paid plans can access Claude for Microsoft 365. The Outlook add-in is included on all paid plans as well, though the announcement offered it in beta.

**Does your organization want to use a Claude account?** That route gives access to all four add-ins.

**Does your organization already have an LLM (large language model) gateway?** It can send the add-ins' traffic through that gateway to Claude models hosted on any of three platforms:
- Amazon Bedrock
- Google Cloud's Vertex AI
- Microsoft Foundry

**Are you a Microsoft 365 Copilot customer?** Copilot customers can also work with Claude AI models directly within Excel and PowerPoint.

The routes differ in which apps Anthropic named for them. The Claude account and the gateway were both described as ways to reach the four add-ins, while the statement about Copilot mentioned two applications, Excel and PowerPoint. A team that wants Claude in Word or Outlook would therefore look to the add-ins, reached by account or by gateway.